Upgrading a Go service to Claude API version `2026-10-21` touches every file that imports Anthropic's SDK, because a new major version of a Go module has a new import path. The edit inserts `/v2` after the module name:

```text
Before: github.com/anthropics/anthropic-sdk-go
After:  github.com/anthropics/anthropic-sdk-go/v2

Before: github.com/anthropics/anthropic-sdk-go/option
After:  github.com/anthropics/anthropic-sdk-go/v2/option
```

Next comes `go get github.com/anthropics/anthropic-sdk-go/v2`. The target is Go SDK 2.0.0, the first release on the new API version. Amazon Bedrock calls to a model numbered 4.6 or lower are excluded from this upgrade.